Ben, a sales rep, skimmed an announcement that his work-email Claude account is being moved into the company organization, then lost the message. He can't remember his cutoff date and worries he will miss it.

His company is running a Claude Enterprise domain claim, which gives members with personal accounts on the domain a 30-day window to move. Affected members receive a reminder with their deadline in two places: by email and in the product. Ben can check his inbox or look in Claude to find the date.

Before that deadline he chooses between bringing his conversations and projects into a new organization account or starting fresh, and he exports any custom skills first since they don't transfer. If he does nothing, he gets a fresh account by default, and his personal account is deactivated in any case.